In code review for a beekeeping records app, a teammate asks whether the request that lets Claude run scripts on hive weights is missing a special opt-in header, and whether its dated type string is still current.

The code execution tool on the Claude API has three current versions, and each builds on the one before it: `code_execution_20250825`, `code_execution_20260120` and `code_execution_20260521`. All three are accepted by every supported model. None of them requires an `anthropic-beta` header, so an entry like this one, from the Python SDK, is enough:

```python
tools=[{"type": "code_execution_20250825", "name": "code_execution"}]
```

The legacy code execution beta headers are still valid opt-ins, so older requests that send them needn't drop them. Acceptance isn't identical behavior everywhere: on Claude Haiku 4.5 the two newer versions behave like `code_execution_20250825`.